**A model is missing from my Claude Code picker because our org restricted it. Can I get around that by typing its name after `/model`?**

No. If your Claude Enterprise admin disabled the model in the claude.ai admin console, typing `/model <name>` for it is rejected with this message:

```
Model '<name>' is restricted by your organization's settings. Run /model to choose a different model.
```

Nothing switches: the session stays on whichever model it was already running. This differs from naming the restricted model at startup through `--model`, `ANTHROPIC_MODEL`, or the `model` setting, where Claude Code shows a notice and begins on an allowed model. Run `/model` with no name to see what you can pick. Organization model restrictions apply in Claude Code v2.1.187 or later.